**Can I hard-code index 0 as the reasoning block?**

*Quick one. Streaming `claude-opus-5-6` through the Messages API with `thinking={"type": "adaptive", "display": "summarized"}`. Safe to treat the first content block as thinking every time?*

No. With adaptive thinking, Claude itself determines whether to think, so a response may contain no thinking block at all. Setting `display: "summarized"` asks for a summary of reasoning when reasoning happens. Identify each block by its type instead of its position: the `content_block_start` event includes `content_block.type`, which reads `"thinking"` or `"text"`, and each delta is labeled `thinking_delta` or `text_delta`. When `claude-opus-5-6` does think, the thinking block streams ahead of the text. Your handler should work correctly in both cases.